**How to re-price catalogue lines on an estimate under the Acme Insurance manual**

This procedure comes from Section 9 of the policy manual for Acme Insurance, the made-up insurer in the desk_agent eval of Anthropic's latency cookbook. Section 9 applies when an adjuster wants a settlement figure on a first-party physical damage claim with the customer on the line. It allows only facts from the claim file and overrides Sections 1 to 6 where those are open to interpretation. Its step 9.4 never accepts a shop's billed figures as is; every line is checked against Appendix A, the parts catalogue.

1. **Check the area.** Remove in full, under EXCL-04, any catalogue line whose Appendix A area the appraiser did not confirm. Read the Area column as printed, since LH or RH in a part name changes nothing. Lines with no catalogue number are never removed here.
2. **Drop duplicates.** Pay each catalogue number once per claim and remove later repeats.
3. **Price the part.** Take the lower of the billed price and the Appendix A list price.
4. **Price the labor.** Multiply the lower of billed and book hours by the lower of the shop's rate and the cap for the shop's state and labor type. If a surviving line's book hours include the labor for other catalogue numbers, pay no labor on those numbers anywhere on the estimate, but still pay their parts.
5. **Depreciate wear items.** Count the part's age in whole years up to the date of loss, starting from its last replacement, or from the vehicle's first in-service date if it was never replaced. Multiply the yearly rate by the age minus any "after year" years, and hold the result between 0% and the stated maximum. Apply it to the payable part price only and leave labor untouched.